An AI agent that has to search Zoom meetings semantically, pull the assets linked to a meeting or retrieve recording resources can do all three through one hosted service. Zoom runs that service as an MCP (Model Context Protocol) server, and the Zoom plugin for Claude in anthropics/knowledge-work-plugins includes it as a bundled connector. The server's address is `mcp-us.zoom.us`.